"A colleague told me to try a different Claude for my lesson plans, but I can't even tell which one I'm using," says Tom, who teaches secondary-school geography. He has been looking for a settings page and hasn't thought to check the chat itself.

The model menu in the Claude app is what he needs, and it sits inside the chat. Tom starts a chat with Claude or opens an existing one. The selected model and effort level appear next to the send button, which tells him what he is using now. To switch, he clicks the model name and chooses the Claude model he would like to chat with instead. If the one his colleague mentioned isn't in the first list, clicking "More models" shows additional options. The new model takes over from Claude's next response.